On Microsoft Foundry, setting `effort` in a system message's `output_config` with Claude Opus 5.6, Fable 5.1, Fable 5.2, Mythos 5.1 or Mythos 5.2 requires a Hosted on Anthropic deployment. Claude Opus 5, Opus 5.5, Sonnet 5.5, Sonnet 5.6 and Haiku 5.5 are also covered on Foundry, without that condition. Claude Platform on AWS has a different gap: the Mythos models lack the capability there. Both rules concern per-message `effort`, the beta named `mid-conversation-output-config-2026-07-01`.